The string `o-xxxxxxxxxx` stands where Anthropic's AWS organization ID should be in the documentation's copies of the Enterprise Frontier Safeguards (EFS) CloudFormation template and Terraform file. An Amazon S3 setup made from either copy fails **Test setup**. The file meant for running is the one from the Create in AWS step of the **Connect storage** dialog box.